On Monday, an engineer at a vending-machine operator began moving Claude's connection to the restocking server from an old signing authority to a new one. By Wednesday the job is only partly done, and a teammate suggests reworking the whole certificate setup in the same maintenance window.

The two jobs run one after the other. On an MCP tunnel in Claude Enterprise, a CA replacement (swapping the certificate authority that is active on the tunnel) must be complete before a change of certificate option begins.

The engineer therefore closes out Monday's work first. Only then does the option change start: a second install with the new option is set up next to the running one and takes over from it. During that period both installs count toward the tunnel limits, and each can be sent any request while both are connected.